The `user.message` event is how you resume a self-hosted Claude Managed Agents session after one of its turns ended with `tool_use_limit_reached_error`. Take care when a client sends it automatically: unless you set a session budget, the session can spend an unlimited amount. A Managed Agents budget's amount is given in cents, so "500" means $5.